Choosing a cheaper model from the current Claude lineup does not shrink the context window or the output limit, since each of the four offers 1M tokens of context and 128K tokens of output on the synchronous Messages API. The lowest base rate starts from $0.10 input and $0.50 output per million tokens, on Claude Haiku 5.5. Above it, $2 / $10 buys Claude Sonnet 5.6, $4 / $20 buys Claude Opus 5.6, and $8 / $40 buys Claude Fable 5.2.